Priya manages the office of a small landscaping company. Her habit is to open whichever AI tool is handy, upload the whole quarterly folder, and see what happens. She suspects she should be choosier but has no rule for how.

Claude Academy's AI Fluency for Small Businesses course calls that choice Delegation. It is the first half of the Delegation-Diligence loop, in which you decide what to hand to AI and later own the result. Delegation means being thoughtful upfront about:

- the right **task** to give AI
- the right **tool** to use
- the right **data** to bring
- what should **stay with you**

For Priya, that might mean handing off one task, such as summarizing seasonal trends. She picks a tool whose privacy settings suit the data's sensitivity, shares a single stripped report instead of the folder, and keeps the pricing decision herself.